Every morning, Diego opens Claude Code and immediately asks about open tickets. The server that provides the ticket tools is slow to connect, so he has been restarting the session in the hope of catching it ready.

Restarting is unnecessary. Claude Code's built-in `WaitForMcpServers` tool waits for one or more MCP servers, the servers that add custom tools, while they are still connecting in the background. The request can then use their tools within the same session. The tool appears only when tool search is disabled. With tool search enabled, `ToolSearch`, which searches for and loads deferred tools, handles the wait instead. If Diego does not see `WaitForMcpServers` in a session that has tool search enabled, nothing is missing.